**Q: My understanding is that Zoom Scribe's fast mode is for a single short file, and that a backlog of old recordings should go through batch. Have I got that right, and how big can a fast mode file be?**

Yes, that matches the Scribe runbook in the partner-built Zoom plugin for Claude. Fast mode handles one short file and gives an immediate JSON response. Batch mode is the choice for many files, long recordings or archive-style processing, which covers your backlog. For fast mode, the runbook lists the current limits from the API spec as a maximum file size of `100 MB` and a maximum duration of `2 hours`.